**Tutorial: a quarterly report of plugins shared with everyone (Python SDK)**

A Claude Enterprise administrator wants to know which members' plugins have been shared with the whole organization. The Plugins API answers this with an Enterprise Admin API key that holds `read:plugins`.

First, separate plugins by owner. Only member-owned plugins have shares, which come from `GET /v1/organizations/plugins/{plugin_id}/shares`. Access to an organization-owned plugin is governed by installation settings, and asking for its shares produces `404`.

Next, fetch the shares of each member-owned plugin:

```python
client = anthropic.Anthropic()

for share in client.organization.plugins.shares.list("plugin_01Mr2wP7sU3aJ8vX5cY6nS9t"):
    print(f"plugin_id: {share.plugin_id}")
```

The loop requests additional pages on its own. A client that pages by hand must look at `next_page`: an unshared plugin yields an empty list, yet an empty page is final only when `next_page` is `null`.

Each share's `target` has one of three types: `organization` (every member), `rbac_group` (a group) or `organization_member` (a named member identified by `user_id`). This report needs only the first, so apply the `target_type` filter with `organization`.

Label the date column "given or last changed". Results arrive sorted by `granted_at` descending, and that timestamp moves to the time of the change if the owner alters the share in claude.ai, so an old share can appear at the top.

Finally, add two notes for readers of the report. A row grants access only while organization-wide sharing is turned on in claude.ai. The report also cannot lead to automated cleanup through this API, which has no operation to create, edit or revoke a share.